**From bundled JavaScript to a native executable**

Bundled JavaScript was what the CLI of Anthropic's terminal coding tool used before it moved to spawning a native binary. The binary reaches each system as an optional dependency specific to its platform. The release that made this switch in how the tool starts was Claude Code version 2.1.113.